The `cease-desist` skill belongs to the ip-legal plugin in Anthropic's claude-for-legal GitHub repository. Invoked as `/ip-legal:cease-desist --send`, it tells Claude to draft a cease-and-desist letter in 13 parts, in this order: sender or letterhead and date, recipient block, Re: line, opening, the right, the infringing conduct, the legal basis, the demand, the deadline, consequences of non-compliance, preservation demand, reservation of rights, and signature block. The result is a draft for attorney review.

```
/ip-legal:cease-desist --send
```